**Deciding who gets chat, Claude Cowork, or Claude Code**

To control which people get chat, which get Claude Cowork, and which get Claude Code, an organization can use the policy key that belongs to each of those three surfaces. The three share one desktop app, yet each has its own key, which leaves the choice of who gets what to the organization. This arrangement is part of the beta of the full Claude Desktop app on AWS, Google Cloud, and Microsoft Foundry, which Anthropic announced on June 22, 2026.